**Q: We varied the weights and nothing changed. Was that effort wasted, and should it even go in the memo?**

It was not wasted and it belongs in the memo, according to the trade-study-report skill in the Claude for Manufacturing plugin. A sensitivity analysis that comes back "stable across the whole plausible range, no flip found" is the evidence that makes a trade-study recommendation strong, and the skill gives it the same weight in the memo as a finding that the decision is fragile. It states that "the absence of sensitivity is itself the finding," and that this finding is the one that lets a reviewer sign off without re-running the numbers.